Suppose Claude produces three tool calls in one response and a Claude Enterprise organization's policy objects to only one of them. With Inference hooks, the organization's AI security server (the HTTPS endpoint Anthropic calls for a verdict) has two choices: allow all three or deny all three. The reason is that the calls arrive listed together in a single request and a verdict is given per request. That request is the tool call frame, which has `type` set to `"tool_call"`.